Cross-app mode in Claude for Microsoft 365 coordinates automatically when a user describes a task that involves several files or apps. Claude uses the Excel, PowerPoint, Word, and Outlook add-ins to read from and write directly to open workbooks, presentations, documents, and email threads, and the user stays in one place. Its reach is limited to files that are currently open, plus the email or event currently open in Outlook. Claude cannot create, open, close, or switch files directly.